**Loading WebAssembly in a Claude Code mod**

*I have a compiled engine as a `.wasm` file. Can a mod use it, and are there limits?*

Yes, on Claude Code v2.1.326 or later. The mods API, passed to hooks as `$`, has `$.wasm.compile`, which turns a file into a module that you then give to `WebAssembly.instantiate`:

```javascript
const compiled = await $.wasm.compile('./engine.wasm')
const instance = await WebAssembly.instantiate(compiled)
```

The file can be at most 64 MiB. Write the path as a string literal. Watch what it's relative to: `$.wasm.compile` resolves the path against the file making the call, whereas relative paths in `$.fs` resolve against the working directory of the session or subagent.